**Q: We have some repos on GitHub and some on GitLab. I assume Claude Tag does the same things on both once they're connected?**

The two differ. Both fall in the code category of Claude Tag connectors (credentials that let Claude act in a tool from Slack channels), and read and write access is recommended for both. What each one adds, and the route Claude uses, is specific to the host:

- **GitHub:** branches, pull requests, review and CI follow-through, all through the Claude GitHub App.
- **GitLab:** issues, merge request comments and pipeline checks, through the GitLab API.

Plan each team's requests around the list for the host that holds its repositories.